**Do I have to reconnect my MCP server every time I open Claude Code?**

*I ran `claude mcp add` yesterday. I figured I'd need to run it again, or do some connect step, before each session.*

Neither is needed. Once a Model Context Protocol (MCP) server has been registered with `claude mcp add`, Claude Code automatically connects to it when Claude Code starts up. Suppose yesterday's command was this:

```bash
claude mcp add documents uv run main.py
```

That registered a server named `documents` along with the command that starts it, `uv run main.py`. When you start Claude Code today, its built-in MCP client connects to `documents` without a further step from you.